**A long procedure that is rarely needed**

Lena, a site reliability engineer, put her team's twelve-step database migration procedure into her agent's `CLAUDE.md`. That file loads every session, so the procedure comes along even when the agent is only fixing a typo.

A skill is the better home in the Claude Agent SDK. Skills are markdown files that give an agent specialized knowledge and invocable workflows, and they load on demand. At startup the agent receives only the skill descriptions. It loads a skill's full content when that skill is relevant.

Lena moves the procedure to `.claude/skills/db-migration/SKILL.md` and keeps `"project"` in `settingSources` (`setting_sources` in Python) so that the skill is discovered. `CLAUDE.md` keeps the conventions that apply to every job, while the full migration text enters context when migration work calls for it.